Asking for a summary of an existing exchange with Claude Opus 4.6 on Amazon Bedrock (`bedrock-runtime`) starts with `pip install -U "anthropic[bedrock]<2"`. That command installs the last major Anthropic Python SDK version before API version `2026-10-21`, which this model doesn't support on Bedrock. Then send the exchange in `messages`, add `compaction={"type": "summarize"}`, and enable the beta feature that accepts it: compaction on demand, whose beta name is `compact-2026-09-04`.

```python
from anthropic import AnthropicBedrock

history = [
    {"role": "user", "content": "What screens does a bike rental app need?"},
    {"role": "assistant", "content": "Map, Booking, and Payment."},
    {"role": "user", "content": "Describe the Booking screen."},
]

client = AnthropicBedrock(aws_region="us-west-2")
response = client.beta.messages.create(
    model="global.anthropic.claude-opus-4-6-v1",
    max_tokens=16000,
    messages=history,
    compaction={"type": "summarize"},
    betas=["compact-2026-09-04"],
)
print(response.stop_reason)
```